A journaling app on Amazon Bedrock is about to start sending user profile IDs with its Claude traffic, and the same quarter it will spin up a second AWS account for a new companion product. Both plans point to linked cloud accounts, which are cloud accounts that you've proved to Anthropic you administer. Sending user profile IDs from Amazon Bedrock, or from Claude Models on Google Cloud (Google managed), is one of the reasons to link. Beginning to use Claude in another account, project, or subscription that needs the same Anthropic programs is another, so the second AWS account gets its own link if it needs them. For each one, enter the ID in the Verification Portal and have an admin run the short setup. Links for Enterprise Frontier Safeguards or zero data retention on Amazon Bedrock start from AWS instead.